A law student reviewing a list of suggested citations has to separate raw research from model guesses that still need confirming against a primary source. Origin tags on each citation make that distinction visible, so Claude is told they must never be removed or merged. Those containing `verify`, for example `[model knowledge — verify]`, are the ones to check before the rest, because they are described as more likely to be fabricated. Both points are stated in `research-start`, a skill of the legal-clinic plugin in Anthropic's claude-for-legal repository.